**`ant auth logout --all` after a Safety Case review**

`ant auth logout --all` is the sign-out to use on Claude Platform when you've finished reading Safety Case messages through CLI sign-in and have no CLI profile besides `flagged-messages`. With another profile available, run this and then switch back to the previous profile:

```bash
ant auth logout --profile flagged-messages
```

Signing out matters because the sign-in for the Safety Cases API (beta) made `flagged-messages` active for every client on the computer. That profile's token only reads flagged messages, so any other request using it fails.